**How do I get an overview of every legal hold at once in the litigation-legal plugin?**

Run `/legal-hold --status` with no matter slug. In the litigation-legal plugin of Anthropic's claude-for-legal GitHub repository, that mode of the `legal-hold` skill reads `_log.yaml`, the matter log, and produces one report on legal holds across the whole portfolio of matters. A slug is the short identifier for a single matter, and the status mode leaves it off because it covers all of them.

```
/legal-hold --status
```

There is a second route to the same report. The `/portfolio-status` command can invoke it, in which case the hold report appears as one section of the portfolio rollup.